Volunteers scoring a youth cricket match tap in every ball, but they want commentary from `claude-haiku-4-5-20251001` only at the end of each over. Parents also ask for a page showing the full exchange. The developer has been keeping a private queue and a separate history list.

The SDK helper for message threads, a beta feature (header `message-threads-2026-08-12`) that sends only new messages per turn, handles both jobs. Appending adds messages without sending a request, and the messages accessor gives the full conversation.

| SDK | Add without sending | Full conversation |
| --- | --- | --- |
| Python, TypeScript, Ruby | `thread.append(...)` | `thread.messages` |
| Java | `thread.append(...)` | `thread.messages()` |
| C# | `thread.Append(...)` | `thread.Messages` |
| Go | `thread.Append(...)` | `thread.Messages()` |
| PHP | `$thread->append(...)` | `$thread->messages()` |

The scoring app appends each ball, sends a turn when the over ends, and renders the parents' page from the conversation.